**Q: A contract sits right at our materiality cutoff. Who decides whether it counts, the lawyer or the diligence-issue-extraction skill?**

A human decides. The skill in the corporate-legal plugin of Anthropic's claude-for-legal repository applies the materiality threshold set in the practice configuration or deal context, but it does not make the materiality call on close cases. The borderline is left to a person. A second stated limit concerns the deal terms: the skill does not negotiate reps and warranties. Its role there is to produce the diligence findings that inform them.